**Tools that stay available after an inference provider switch**

Changing the backend of a self-hosted Claude Managed Agents server, for instance from `anthropic` (the Claude API) to `bedrock` or to your own `gateway`, can remove features such as web tools. Three kinds of tools remain available whichever provider answers model calls. They are the tools your workers run, MCP tools, and custom tools. An agent whose provider lacks `web_search` or `web_fetch` can therefore get web access from a custom tool or an MCP server.